Access Transparency records access by Anthropic personnel to the data that the feature covers. Once it is on, you can't turn it off. On Claude Platform on AWS, this is a change to understand before accepting the terms for Enterprise Frontier Safeguards (EFS), which is in beta. Your Anthropic account team can tell you which of your organizations and workspaces have Access Transparency.